A manufacturer of industrial pumps has hired Tomasz as its first marketing manager. His analytics show that traffic is up, yet he cannot tell his director which businesses are behind the visits or whether they are the kind the firm wants to sell to.

Leadfeeder is a service that addresses both questions. According to its plugin listing on the Claude marketplace, Leadfeeder shows which companies are on a user's site and how well they fit the user's ideal customer. The first part gives Tomasz company names for his traffic, and the second tells him which names deserve attention. If he works in Claude, he can install the Leadfeeder plugin, sign in with his own Leadfeeder account, and ask Claude to identify the high-intent accounts among those visitors.